Checkout error rates at Rafael's online store drifted out of range overnight, and nobody looked until morning. As service owner, he wants the investigation to begin sooner while the decision stays with a person. Anthropic's article "The path to an AI-native SDLC" describes such a setup at the Walk level of the Maintain stage, Walk being the level where people approve.

When a metric goes outside its normal range, a script starts Claude with read-only access. Claude investigates and writes an intent.md, a file that states what to build. The service owner or on-call engineer then decides whether to fix the problem now, schedule it or dismiss it. The same level addresses vulnerabilities found between scans: Claude Security (beta) scans code regularly, checks its findings and suggests patches for people to review.